Yesterday a podcast-editing assistant's saved note on episode formatting read differently, and the producer preferred the old wording. The developer has listed the note's history and sees IDs and operations, but needs the text itself.

With memory stores in Claude Managed Agents (beta), each change to a memory is recorded as an immutable memory version. Retrieving one version gives back every field of the list response and adds the full `content` body, spelled `Content` in C# and Go. The Python SDK call takes a version ID from the list and the store's ID:

```python
version = client.beta.memory_stores.memory_versions.retrieve(
    version_id,
    memory_store_id=store.id,
)
print(version.content)
```

No dedicated restore endpoint exists. To bring the old wording back, the developer writes that `content` to the memory with `client.beta.memory_stores.memories.update()`. Past versions might be deleted after 30 days, so an older one may no longer be retrievable.